**Q: I assumed files uploaded to the Claude API vanish once the conversation ends. Should I upload again for tomorrow's batch of questions?**

There is no need. A file uploaded through the Claude Files API persists until one of two things happens: you delete it, or it reaches an expiry that you chose to set when uploading. Expiry is optional. If you set none, the same file ID still works in tomorrow's Messages API requests unless the file has been deleted.

In the TypeScript SDK (0.119.0 or later), you remove a file by its ID:

```typescript
await client.files.delete("file_011CNha8iCJcU1wXNR6q4V8w");
```

To give a file a limited lifetime instead, pass `expires_in_seconds` to `client.files.upload`.